Whether two trademarks are likely to be confused is treated as the attorney's call in Anthropic's ip-legal plugin. Claude's part is narrower: it surfaces earlier marks that could be confusingly similar to the proposed one and stops short of ruling on likelihood of confusion. Within the `/clearance` skill of the claude-for-legal repository, the step that gathers those prior marks is named the similar marks check.